A freelance developer named Tomás built shared browsing for a travel agency's booking site. On Monday the client forwards three screenshots showing the numbers 1001, 1011 and 1016 and asks whether they are all the same bug.

They are three different errors. The site uses the Zoom Cobrowse SDK, Zoom's toolkit for collaborative browsing on the web, and the zoom-cobrowse-sdk skill in the partner-built Zoom plugin (anthropics/knowledge-work-plugins on GitHub) names each code. According to the skill, 1001 is `SESSION_START_FAILED`, 1011 is `SESSION_JOIN_FAILED` and 1016 is `NETWORK_ERROR`. All three sit in its session-error category.

Going by those names, Tomás can tell the client that one report concerns starting a session, another concerns joining one, and the third is a network error. He then opens the skill's `troubleshooting/error-codes.md`, which has a separate entry for each of the three codes.